**When a Managed Agents webhook I've already processed shows up again, should I reply with an error so that Anthropic knows it's a duplicate?**

Acknowledge it with 204 and do nothing else. Deliveries of Managed Agents webhooks can be retried, so the same event may reach your endpoint more than once. The `event.id` value belongs to the event and not to the delivery, which means every retry carries it unchanged. Record each ID you process and check for it after verification. In a Python Flask handler, where `event` comes from `client.beta.webhooks.unwrap()` and `seen_event_ids` is your own store:

```python
if event.id in seen_event_ids:
    return "", 204
seen_event_ids.add(event.id)
```

Place this check ahead of any side effect, such as notifying a user or alerting on-call.